**Q: Experienced user here. I rely on `/goal` and `/code-review` to decide when a Claude Code task is finished. Is that as strict as gating on tests?**

It isn't. For deciding when a task is done, `/goal`, `/code-review` and a request for evidence are all non-deterministic: Claude, the model, makes the call. That is often what you want, but it carries no guarantee.

The deterministic options are tests, a typecheck, a `Stop` hook and CI. You configure these, so the verdict doesn't rest on Claude's judgment. If your project has a check that has to pass before anything counts as done, put it in one of those four forms rather than relying on the commands alone.